**How to Set Up the Zoom Plugin for Claude and Look Up Remote Assist**

These steps cover the partner-built Zoom plugin in the `anthropics/knowledge-work-plugins` repository, which is meant for planning, building, and debugging Zoom integrations.

**1. Install the plugin.** Install the `partner-built/zoom-plugin` directory as a local Claude plugin. The manifest is `.claude-plugin/plugin.json`, and the bundled Zoom MCP connectors are defined in `.mcp.json`.

**2. Export tokens if you plan to use the bundled MCP servers.** The README says to export bearer tokens beforehand for the Zoom surfaces you want Claude to use:

```bash
export ZOOM_MCP_ACCESS_TOKEN="your_zoom_user_oauth_access_token"
export ZOOM_DOCS_MCP_ACCESS_TOKEN="your_zoom_docs_mcp_access_token"
export ZOOM_WHITEBOARD_MCP_ACCESS_TOKEN="your_zoom_user_oauth_access_token"
```

**3. Get routed from an idea.** The plugin's slash workflows are implemented as skills under `skills/`. If you have a Zoom app idea, `/start` routes you to the right product and build path, while `/setup-zoom-oauth` helps you choose the auth model, scopes, and redirect flow.

**4. Open the Remote Assist example.** The `cobrowse-sdk` skill keeps it at `skills/cobrowse-sdk/examples/remote-assist.md`. According to that page, remote assist is the feature that lets approved agent interactions happen during active sessions, and scrolling is the example it offers. Both conditions belong to the description: the interaction is an approved one, and the session is active.

**5. Follow the official references.** The Remote Assist page ends with two entries, "Features (official)" and "API (official)", which are where it sends readers after its one-sentence definition.